The RBAC Group order for Claude Code managed settings has a maximum number of groups. When a Claude Enterprise organization has reached it, a write to `POST /v1/organizations/claude_code/managed_settings/rbac_groups/{rbac_group_id}` in the beta Claude Code Managed Settings API can be rejected with HTTP 400, and another group's settings have to be deleted before trying again. The response body identifies this case by setting `error.details.error_code` to `rbac_group_order_limit_exceeded`.